**Admin API key (`sk-ant-admin01-...`) and the Compliance API**

An Admin API key, recognizable by its `sk-ant-admin01-` prefix, cannot authenticate calls to the Claude Compliance API's organization, user, role, group, or settings endpoints. Each such call returns 403 Forbidden. These endpoints accept one key type only, the Compliance Access Key, whose values begin with `sk-ant-api01-`. That key is created in claude.ai. When the parent organization is enrolled in Centralized Management, it is created at admin.claude.com.